**Q: Where do I pick my usage tier when setting up the Claude API? I assumed it was a plan I choose at signup and then keep.**

You don't select it. Placement on a Claude API usage tier happens automatically, and it is your organization that gets placed. The tier is also not permanent: an organization can move up to a higher one over time. A tier matters because it carries the organization's spend limit (the maximum monthly cost of API usage) and its rate limits (the maximum requests and tokens per minute). To see the rate limits that currently apply to you, open `https://platform.claude.com/spending/rate-limits` in the Claude Console.